**`modelOverrides` for unrecognized deployment names in Claude Code fallback**

`modelOverrides` maps a model version's ID to a deployment name, which matters for automatic fallback of safety-flagged requests on Amazon Bedrock, Google Cloud's Agent Platform, and Microsoft Foundry. If your session uses a name Claude Code doesn't recognize, such as `team-prod`, and it runs Opus 5 or later or Sonnet 5.5 or later, map that version's ID to the name in `modelOverrides`. Then follow that version's fallback setup. Without a mapping, Claude Code v2.1.312 or later uses the same fallback models as for a Fable model.